**How to build a search team with Claude Managed Agents in Python**

These steps create a cheap web-reading worker and a frontier orchestrator, following the Claude Cookbook notebook of July 2, 2026. It installs `anthropic>=2.0.0` and defaults to `claude-fable-5-1` for orchestration and `claude-sonnet-5-5` for workers. Pass the beta `managed-agents-2026-04-01` when creating each agent.

1. Create the worker first. A worker, also called a subagent, is an ordinary agent: a model, a toolset and a system prompt.
2. Create the orchestrator and put the worker's ID in `subagents.predefined_agents`. That listing is what makes the worker available for delegation.
3. Set `subagents.inline_agents` and `workflows` to `{"type": "disabled"}`. If either stays on, tasks could go to agents you did not list, and the expensive/cheap split loses its guarantee.

```python
import anthropic

BETAS = ["managed-agents-2026-04-01"]
client = anthropic.Anthropic()

worker = client.beta.agents.create(
    name="search-worker",
    model="claude-sonnet-5-5",
    tools=[{
        "type": "agent_toolset_20260401",
        "default_config": {"enabled": False},
        "configs": [
            {"name": "web_search", "enabled": True},
            {"name": "web_fetch", "enabled": True},
        ],
    }],
    system="Research one sub-question. Finish by calling send_to_parent with your report.",
    betas=BETAS,
)

orchestrator = client.beta.agents.create(
    name="search-orchestrator",
    model="claude-fable-5-1",
    multiagent={
        "type": "multiagent_20261001",
        "subagents": {
            "type": "enabled",
            "inline_agents": {"type": "disabled"},
            "predefined_agents": [{"type": "agent", "id": worker.id}],
        },
        "workflows": {"type": "disabled"},
    },
    system="Delegate each sub-question to search-worker, then synthesize the reports.",
    betas=BETAS,
)
```

The orchestrator call has no `tools` argument because it needs none. Its `multiagent` block causes the server to supply `create_agent`, `send_to_agent` and `list_agents`, while workers receive `send_to_parent` the same way. You write no definitions for any of the four, even though the worker's prompt mentions one by name.